Every sandbox values file running in gateway mode has to identify the server's two Services before `helm upgrade` can succeed. This applies to Kubernetes deployments of self-hosted Claude Managed Agents whose first install was release 0.15.0 or earlier. Look for files containing `egress.mode: gateway`. When the server values file has `earlierNames: true`, the objects still carry the `cma-onprem` name, so `serverService` and `serverEgressService` take these values:

```yaml
egress:
  gateway:
    serverService: cma-onprem
    serverEgressService: cma-onprem-egress
```